Can your authorization server take an RFC 7523 JWT bearer token request with no client authentication, and can you read the header and claims of the JWT inside it? Does your MCP server run on streamable HTTP, implement MCP authorization, and answer at a public `https` address on the default port? Every answer must be yes before you can accept workload authorization grants, the beta, request-only JWTs with which agents in Claude Managed Agents obtain access tokens.